**Client features in Ruby SDK 0.1.0-beta.7**

Version 0.1.0-beta.7 of the Anthropic Ruby SDK, released 2025-05-15, added several client features. It enabled setting the base URL from an environment variable and raised the default connection pool size limit to a minimum of 99. Base client options were exposed as read-only attributes, and recursive `#to_h` conversion was exposed as well. The release also added webmock support for testing.